**Questions and answers: finding a lesson in Claude Academy's "AI Capabilities and Limitations"**

*Where is the lesson "How AI Gets Its Character"?*
It is the third and last lesson of "Getting started", the section that opens the course. The two lessons before it are "Intro to AI Capabilities and Limitations" and "What We Mean by AI".

*Which topics have sections of their own?*
Four topics do: Next Token Prediction, Knowledge, Working Memory and Steerability. These core sections come after "Getting started" and before the closing section, "Putting it all together and next steps".

*I am looking for "When Properties Collide". Is it part of Steerability?*
No. "When Properties Collide" belongs to "Putting it all together and next steps", the section that comes after Steerability. That closing section also contains the lesson "Next Steps".

*Does each topic end with a quiz?*
The course has one quiz only, and it is called the Course Quiz. Claude Academy labels it "Quiz 1 of 1", and it sits near the end of the course instead of inside any of the four topic sections.

*How much time should I set aside for the Course Quiz?*
Its listed length is 8 minutes.

*What comes just before and just after the quiz?*
The lesson "Next Steps" comes before the Course Quiz, and a completion badge comes after it.